Perceivable, Operable, Understandable and Robust are the four headings that sort the accessibility criteria Claude consults during a WCAG 2.1 AA audit of a design or page. Each numbered criterion, such as 1.4.3 on contrast or 2.1.1 on keyboard access, sits under one of them. This grouping comes from the quick reference inside accessibility-review, a skill in Anthropic's Design plugin in the knowledge-work-plugins repository.